A request that names a skill but declares no code execution tool is missing a requirement, because Agent Skills on the Messages API work only alongside code execution. When reviewing Go code that loads skills through `Container`, look at `Tools` next. In the Anthropic Go SDK, the entry to expect there is a code execution tool such as `CodeExecutionTool20260521Param`, wrapped in `anthropic.ToolUnionParam`:

```go
tools := []anthropic.ToolUnionParam{
    {OfCodeExecutionTool20260521: &anthropic.CodeExecutionTool20260521Param{}},
}
```

The empty struct literal is enough for this tool, and it is sent through the non-beta `client.Messages.New`.